**`.new(type: "text")` under Sorbet on Ruby SDK v2**

`.new(type: "text")` no longer type-checks with Sorbet in Claude Ruby SDK v2 (API version `2026-10-21`). It passed before because `Type::OrSymbol` allowed a `String`. That alias and `Type::TaggedSymbol` were removed with the one-value enum modules, and a required single-valued `type` is now a `Symbol`. Pass `:text` or leave the keyword out. RBS changes too: each class's `type_` alias is gone, and the field is typed as the literal, for example `:text`.